**I expected a `403` when the Claude Tag API blocks a Bundle edit, yet I keep seeing `400`. Is that normal?**

Yes. The group called Bundle errors always has status `400`. It contains four codes, found in `error.details.error_code`:

- `bundle_on_call`
- `bundle_attachment_not_supported`
- `cmek_operation_unsupported`
- `cmek_not_ruled_out`

They come from a request to change a Bundle's instructions, repositories, plugins, credentials, or domain entries. CMEK in the last two codes stands for customer-managed encryption keys. Status `403` belongs to a different group, the access errors, whose cause is the kind of key, its scopes, or a change that the organization can't make. The Claude Tag API is in beta and available to Claude Enterprise organizations only.